A platform engineer at a logistics company maintains an internal gateway that drops every request header it doesn't recognize. Several teams now send traffic to Claude through it, and Dmitri needs the list of headers to let through.

For the beta Create a Message endpoint of the Claude API, `POST /v1/messages`, there are four headers to add to that allow list, all of them optional:

- `anthropic-version`, a string
- `anthropic-beta`, an array of beta values
- `anthropic-user-profile-id`, a string
- `anthropic-workspace-id`, a string

Because each one is optional, his gateway shouldn't reject a request that leaves any of them out. His validation also has to treat `anthropic-beta` differently from the other three: it holds a list of values, while `anthropic-version`, `anthropic-user-profile-id` and `anthropic-workspace-id` each hold a single string.